The tool's `type` value is what a migration off the legacy code execution tool changes in a Claude API request. The legacy, Python-only value gives way to a current one:

```diff
- "type": "code_execution_20250522"
+ "type": "code_execution_20250825"
```

Applications that parse responses programmatically have a second task. The result block types change with the upgrade, so their response handling has to be reviewed against the new types for Bash and file operations.